# Troubleshooting Claude for Financial Services Skills

These entries cover the Claude for Financial Services Skills, a research preview set of six financial Skills open to Claude for Financial Services users who sign up on the waitlist and are granted access.

## Members of an Enterprise organization see no Skills

Check whether only one of the two required switches is on. Code execution and Skills must both be enabled for the organization by an Owner. To reach them, the Owner opens Organization settings, searches for "Skills" and clicks the first result.

## A member wants a different set of skills

Once Skills are enabled for the organization, members handle this individually. They open their skills, add the ones they need and remove the ones they don't. Uploading their own skills is also possible.

## It is unclear whether Claude will use the right Skill

Claude selects a Skill automatically when it is relevant to the request. "Comps analysis for ABC Corp" triggers the comps analysis Skill, and "Create a DCF model for Company XYZ" triggers the Discounted Cash Flow (DCF) modeling Skill. To guarantee its use, say so in the prompt by appending an instruction such as "please use DCF skill."

## A number in the comps spreadsheet doesn't tie out

Tell Claude which figure is off and ask it to revise. Discrepancies surface when the output is reviewed like a first draft from a new analyst, which for comps means tracing two or three multiples back to the underlying fundamentals.

## The peers differ from the ones you would choose

This is expected. Read the peer selection rationale against your own list, then swap a peer or change an assumption as your judgment dictates.